Fatima automates code audits at a publishing company with Claude Code. Her house rules for every delegated helper have grown to several pages, and squeezing them into one shell argument has become unmanageable.

She currently uses `--append-subagent-system-prompt`, which in non-interactive mode appends text to the end of every subagent's system prompt. A subagent is a specialized assistant that Claude hands tasks to. For text too long to pass on the command line, she saves it to a file and passes the path with `--append-subagent-system-prompt-file` instead:

```bash
claude -p --append-subagent-system-prompt-file ./house-rules.txt "Review my changes"
```

The appended text covers nested subagents but not a forked subagent, which reuses the conversation's own prompt. Version requirements differ between the two flags. The file flag needs Claude Code v2.1.261 or later, while the inline flag needs v2.1.205 or later.